# Code review: an `s3_object` entry for a Bedrock Managed Agents session

A pull request adds this entry to `resources` in a beta Create Session call for Claude Managed Agents on Amazon Bedrock (`POST /anthropic/v1/sessions`). An `s3_object` copies one S3 object into the session's sandbox.

```json
{
  "type": "s3_object",
  "mount_path": "/mnt/workspace",
  "region": "us-east-1",
  "s3_uri": "s3://acme-finance/_drafts/Q3 report.xlsx"
}
```

**`mount_path` names a folder.** For an object it must be the full path of the copied file, name included. `/mnt/workspace` itself is refused, though a path beneath it is accepted. The path stays under `/mnt/`, uses only letters, digits, `.`, `_`, `-` and `/`, has no empty, "." or ".." segment and no trailing `/`, and fits 1024 characters with 255 per segment. A location the session's tools cannot write to ends in `s3_copy_error`, and one on storage shared between sessions ends in `mount_path_conflict_error`.

**The folder `_drafts` breaks the naming rule.** Each folder name must start with an ASCII letter or digit and contain only ASCII letters, digits, `.`, `_` and `-`.

**The object name has a space.** Names like `Q3 report.xlsx` can be rejected with a 400 error, and retrying changes nothing. Copy the object to a compliant name and send that. The URI takes the form `s3://bucket/name` or `s3://bucket/folder/name`, without a trailing `/`, within 1024 bytes overall and 255 bytes for each name after the bucket.

**Confirm the size.** The ceiling is 100 MB per object and 250 MB for a session's objects together, with 1 MB meaning 1,000,000 bytes.

Suggested version, adding one of the two optional fields, `description` and `instructions`:

```json
{
  "type": "s3_object",
  "mount_path": "/mnt/workspace/q3-report.xlsx",
  "region": "us-east-1",
  "s3_uri": "s3://acme-finance/drafts/q3-report.xlsx",
  "description": "Draft third-quarter report."
}
```